**Q: Reviewing our Claude Code setup: is the gateway's pinned certificate checked only when fetching managed settings? And could an MCP server's token show up in debug logs?**

Claude Code 2.1.257 (September 1, 2026) tightened both areas. The managed settings fetch already verified the Claude apps gateway's pinned TLS certificate, and this release extended that check to gateway sign-in requests and token refresh requests. It is therefore no longer limited to the settings fetch.

For logging, the release redacted credentials carried in an MCP server's URL or in its request headers. The redaction applies to the debug and error logs for MCP connections and for OAuth.